Every request from a smart-home agent drags along definitions for dozens of lights, locks and thermostats, plus a long set of house rules. None of it changes during a conversation.

With a message thread on the Claude Messages API (beta, header `message-threads-2026-08-12`), those fields travel once. The agent sends `system` and `tools` on the request that has `"thread": {"type": "create"}`, and the thread keeps their values. Requests with `"type": "continue"` leave both fields out; including either one, even as `null`, returns a 400 error.

The agent should not throw the definitions away after the first turn, though. When a continue request returns a 404 error with the code `thread_not_found`, the conversation has to be replayed in a new create request, and that request needs `system` and `tools` again alongside the full message history.